**Handover memo: the code-change agents you are inheriting**

You now own our three agents on Claude Managed Agents (beta, Python SDK). They run together as a multiagent session, in which one coordinator delegates to others that work in separate threads inside the same container.

*What exists.* Each agent came from its own `client.beta.agents.create(...)` call. "Engineering lead" runs on `claude-opus-5-6`. "Concurrency reviewer" and "Test writer" both run on `claude-sonnet-5-6`. The `multiagent` argument appears on the lead alone, and it points at the specialists by ID, using the objects the earlier calls returned:

```python
multiagent={"type": "multiagent_20261001",
            "subagents": {"type": "enabled",
                          "predefined_agents": [reviewer.id, test_writer.id, {"type": "self"}],
                          "inline_agents": {"type": "disabled"}},
            "workflows": {"type": "enabled", "predefined_agents": [reviewer.id],
                          "inline_agents": {"type": "disabled"}}}
```

*What the lead's `system` prompt orders.* The lead edits the code first, on its own. Only then does it delegate, sending work to three reviewers and the test writer in parallel. When reports return, it merges the reviewers' findings, removes duplicates, and checks every finding against the code before acting on it. It fixes what needs fixing and asks the test writer for a re-run. Design decisions and the final summary are never delegated.

*Why the two lists differ.* A workflow run handles work with many pieces better than a few spawned threads do. Our prompt uses a run for exactly one purpose, stated in this sentence: "When the change touches more files than three reviewers can cover, start a workflow run that gives each file to a Concurrency reviewer instead." Since runs hand files only to reviewers, `workflows.predefined_agents` holds `reviewer.id` and nothing else, while the `subagents` list holds both specialists and the `self` entry.

*When not to use the team.* A small single-step task is a poor fit, because each delegation costs a round-trip and a re-briefing.